**`403 user_profile_billing_not_authorized` after an unlink**

`403 user_profile_billing_not_authorized` is the error returned for a request that bills a customer who has been unlinked, in Linked billing on Claude Platform OAuth (beta). A request sent with the customer's access token can get `401 authentication_error` instead. The unlink doesn't prevent you from serving that customer: with `bill_to: "self"`, the request runs at your own cost.